**Tool definitions have an `input_schema`, but how does the code Claude writes know that my rows contain a `revenue` field?**

Tell it in the tool's `description`. With programmatic tool calling on the Claude API (code execution tool `code_execution_20260120` or later), the script receives your `tool_result` text as a string, so describe the output format and schema in detail. On a supported model such as `claude-opus-5-6`, stating that the tool returns JSON leads Claude to attempt to deserialize and process the result in Python code:

```python
import json

rows = json.loads(await query_database({'sql': '<sql>'}))
top_customers = sorted(rows, key=lambda x: x['revenue'], reverse=True)[:5]
print(f'Top 5 customers: {top_customers}')
```

This script sorts the rows by revenue and prints only the top five. More detail about the output schema improves how well Claude handles the response in code.